**Know the reach of a fix before applying it: Claude configuration changes by scope**

Several Claude errors are resolved outside the request body, and each remedy acts at a different level.

**AWS account.** When all requests to Claude Platform on AWS come back with "Outbound web identity federation is disabled for your account", the remedy is one AWS CLI command:

```bash
aws iam enable-outbound-web-identity-federation
```

A single run is enough for an account. A team that sees the message in two AWS accounts runs the command in each of them.

**Workspace.** Some Claude models require 30-day data retention, and calling one from a workspace that has 30-day retention enabled makes it usable. The scope is the whole workspace: its requests to all other models fall under the same setting and are retained too.

**Host.** Three hosts are getting TLS certificates with P-384 keys: `api.anthropic.com`, `platform.claude.com`, and `claude.ai`. Look for certificate pins, which restrict a client to a particular certificate, and delete any that target a leaf or intermediate certificate for these hosts. Check P-384 support in your client or proxy now, although most clients will turn out to need no change.

**Connection direction.** A proxy or gateway has an incoming side and an outgoing side. If it can't complete a P-384 handshake, enable TLS 1.3 (recommended) or the curve `secp384r1` on the outgoing side. Leave the TLS versions and curves it already offers in place, since turning them off can break connections.